The pager wakes an on-call engineer in the middle of the night, and the failing service is one she has never touched. Augment Code presents its chat as help for this moment. In Anthropic's case study, co-founder Scott Dietzen said, “During a 2:00 AM outage, you can ask our chat about the issue and immediately get oriented toward the solution.” The method is simply to describe the problem to the chat, which lets developers query their own codebase. Dietzen's reason for relying on it: “You can trust the answer because the AI understands how all the components interconnect.” Augment's tools combine Claude on Google Cloud with other AI models. The claims about speed and trustworthiness are Dietzen's.